**Pre-change checklist: editing a guest policy in Claude Tag**

Work through these items before sending a `guest_policy` change with the Claude Tag API, a beta for Claude Enterprise organizations only (beta header `experimental-claude-tag-2026-10-21`). The guest policy decides what Claude does in a Slack channel while a Slack guest is present.

1. **Confirm the value.** `{"type": "allow"}` (**Full access** in claude.ai) keeps Claude answering. `{"type": "restrict"}` (**Restrict**) stops its answers. `{"type": "channel_only"}` (**Channel only**) lets it answer with just the Bundles attached to that channel itself. An organization that lacks `channel_only` gets `400` when it tries to set it.

2. **Count who is affected.** The policy isn't limited to the guest. As long as a guest is in the channel, it holds for every person there.

3. **Check whether the channel is shared.** In a channel shared through Slack Connect or across an Enterprise Grid, the guest restrictions can apply although no guest has joined.

4. **For a channel-level change, expect interruptions.** Running sessions in that channel can end. This holds for Update Slack Channel and also when Set Up Slack Channel makes the change. The sessions end in the background, so the response can arrive before they have ended.

5. **For a workspace-level change, expect delayed effects.** No session ends at the moment of the change. In each channel that inherits the workspace's policy, a session can end when its next message arrives.

A request body that applies **Channel only** and leaves the other settings unchanged looks like this:

```json
{
  "settings": {
    "guest_policy": {"type": "channel_only"}
  }
}
```